**How to assemble a design spec in Claude Cowork**

This procedure, from Claude Academy's "Design spec from scattered threads" use case, turns Slack threads, meeting notes and screenshots into one review-ready spec.

**1. Add a connector for each tool.** A connector lets Claude work directly with one of your systems, and you decide its permissions and access.

- Slack lets Claude read the project channel and the DM threads where decisions were actually made.
- Notion lets Claude pull the meeting notes and the PRD draft, then write the finished spec back to the project page.
- Figma is optional. It lets Claude reference the exploration frames and bring screenshot annotations into the spec.

**2. Set a working folder.** Drag the files you plan to use into one folder on your machine and point Claude at it. A folder named Design / Checkout-Redesign might hold:

```
slack-export-checkout.txt
kickoff-notes.docx
current-flow-screens.png
```

Claude reads its inputs from this folder and saves the assembled spec into the same place. With everything side by side, a thread, a page of notes and a screenshot each count equally.

**3. Send the prompt.** With the folder selected in Cowork's chat bar, paste:

```
Assemble everything in this folder into a single design spec. Structure it as problem, goals, constraints, proposed solution, open questions, and out of scope. Quote the source for any decision already made and flag anything contradictory.
```

**4. Open the result.** The spec appears in the working folder, organized under the six headings that the prompt lists.